**How thinking works on Claude Fable 5.2**

Claude Fable 5.2 (model ID `claude-fable-5-2` on the Claude API) has exactly one thinking mode, adaptive thinking. In this mode the model decides for itself how much to think before it answers. The mode is always on, and a developer has no way to switch it off. Extended thinking, the manual `budget_tokens` mode, belongs to earlier models.

Since thinking cannot be disabled, the developer's lever is the effort parameter. Effort steers how deeply Claude Fable 5.2 thinks, and it is also the control for latency and cost. On the Claude API its default for this model is `high`. The level is meant to be chosen for each workload, so an application that runs both multistep research and shorter analysis jobs should decide on effort separately for each of them.

Thinking also affects how a conversation's history is handled. Claude Fable 5.2 is subject to preserved thinking, a rule about thinking blocks, the parts of a conversation that hold the model's thinking. When an application edits earlier turns, the thinking blocks are invalidated. An agent loop that rewrites past messages between requests has to account for this.

The three behaviors answer three different questions about Claude Fable 5.2:

- Whether the model thinks adaptively is fixed, because the mode is permanent.
- How deeply it thinks is adjustable through effort.
- Whether existing thinking blocks stay valid depends on what happens to earlier turns, because edits to those turns invalidate them.